**Q: anthropic-version value for the Compliance API org settings call?**

Anthropic's example request for `GET /v1/compliance/organizations/{organization_id}/settings` sends `anthropic-version: 2026-10-21`. That endpoint is the Compliance API's Get effective organization settings call, which reports the settings currently in force for an organization.

```bash
curl https://api.anthropic.com/v1/compliance/organizations/$ORGANIZATION_ID/settings \
    -H 'anthropic-version: 2026-10-21' \
    -H "Authorization: Bearer $ANTHROPIC_COMPLIANCE_API_KEY"
```

The `anthropic-version` header takes a string, and `2026-10-21` is the value in the example, sent alongside a Compliance API key passed as a bearer token. Replace `$ORGANIZATION_ID` with the organization's UUID. If that organization is unknown or lies outside the key's organization hierarchy, the response is a 404.